**Q: So I gave my coding agent a four-part task, went for coffee, and came back to find it had done part one and was asking whether to go on. It's Claude Sonnet 5.5 at `medium` effort. Did I break something?**

Probably not, as this is a known pattern. On agentic coding tasks at `low` and `medium` effort, Claude Sonnet 5.5 sometimes checks in before the job is complete. Stopping after one piece of a multipart task is one form. It may also pause to get a plan confirmed, or ask you something it could have worked out itself.

Raise the effort level first, for example from `medium` to `high`. Effort is the setting for how much the model thinks, and `high` suits harder or longer agentic tasks.